At a company on Slack Enterprise Grid, sales and engineering live in separate workspaces. An administrator, Joanne, gets a question from an account executive: can a customer-bug thread he has been working through with Claude, in a public sales channel, be continued over in engineering's workspace?

It can, with the `!fork` command in Claude Tag (Claude in Slack), under specific conditions. On Enterprise Grid, a public channel in another workspace of the grid is a valid destination when that workspace is paired to the same Claude organization. A channel shared across workspaces is not a valid destination.

Joanne confirms the pairing and points him to a public engineering channel that isn't shared, where he and Claude are both members. From inside his thread he sends:

```text
@Claude !fork #eng-triage reproduce the export bug described here
```

He selects the channel from Slack's `#` autocomplete.